A support engineer had Claude triage bugs on a remote server, pulling details through a ticket-lookup tool that her company installed on her laptop. During a flight with no network, the code analysis went ahead, but every ticket lookup failed.

The lookup tool comes from an MCP server, a program that supplies tools to Claude, and this one runs on the device. In a Claude Desktop SSH remote session, the Claude Code engine runs on the host, so calls to such tools need an answer from Claude Desktop. While Claude Desktop is disconnected, a call to a tool from an MCP server that runs on the device fails after about 30 seconds. Managed MCP servers are included in this rule.

For work that relies on the ticket lookups, she should keep the laptop awake and connected until the task is done.